Cloud sandboxes of the `limited` kind in Claude Managed Agents (beta, header `managed-agents-2026-04-01`) come with a restriction on code that runs inside them: the Claude API rejects some of the calls that code makes. Many of the affected calls are still accepted before December 14, 2026, and they should be out of the sandbox by then. The work covers API keys, Claude API access tokens and other Claude credentials, because credentials other than API keys can fail on the same calls.